**`Hooks:` duration lines in the debug log**

A `Hooks:` line that ends in a duration records a finished command hook in the debug log of Claude Code v2.1.296 or later, whatever the hook printed. Command hooks on tool events, `UserPromptSubmit`, `SessionStart`, `Stop` and several other events each leave one. The line lists the event name joined by a colon to the matched value, the command in brackets, the plugin if there is one, how the run ended, and the time taken. Searching for these lines finds slow hooks.

```text
Hooks: PostToolUse:Write [.claude/hooks/log-write.sh] finished with status 0 (31ms)
```